`Bearer`, on Sentry's hosted MCP server, always means a token minted by that server's own OAuth flow, as the README of the Sentry triage Managed Agents quickstart describes it. Such a token is bound to the user who approved it and inherits that user's standing in the organization: SSO link, 2FA and membership. Organizations with enforced SSO or similar identity policies can reject these tokens on every API call.